Sixteen minutes of silence ends a session on the Code tab of Claude Desktop on third-party (3P). That ceiling is why the stream idle timeout stops making a difference on the Code tab once it exceeds 900 seconds, even though the accepted range runs from 300 up to 1,800. Left unset, the timeout is 300 seconds. The integer key holding this value is `inferenceStreamIdleTimeoutSec`, which arrived in version 1.44121.1 and works with the LLM gateway provider only.